A translator named Kwame logged in at claude.ai three months ago and has never been asked to log in again. A colleague told him that logins to the Claude web app last 28 days, so he suspects that something is broken.

Nothing is wrong. A login at claude.ai does create a session with a duration of 28 days, but that figure governs how long an inactive user stays logged in. When Kwame takes any action on claude.ai, even reloading the page, his session is automatically refreshed every hour to 28 days from that point in time. Because he works in Claude most weekdays, the end date keeps moving forward. If he wants to end his sessions deliberately, he can click "Log Out" under Settings > Account on the web, which signs him out on all devices.